`show_full_output` is an input of the Claude Code Base Action (`anthropics/claude-code-base-action`) that displays the full JSON output of a run. The README attaches a warning to it: the output may expose secrets. Its default is `'false'`, with one exception. When GitHub Actions debug mode is active, the action turns `show_full_output` on automatically.